# Code review: ordering `initial_events` for a Managed Agents deployment

A pull request proposes this JSON `initial_events` array for `POST /v1/deployments` in the Claude API's beta Managed Agents. Each new session of the deployment receives these events.

```json
[
  {"type": "system.message", "content": [{"type": "text", "text": "Write in British English."}]},
  {"type": "user.define_outcome", "description": "A release summary.",
   "rubric": {"type": "text", "content": "Covers every merged change."},
   "max_iterations": 30},
  {"type": "user.message", "content": "Keep it to one page."}
]
```

**The system message is misplaced.** A `system.message` has to be the final event and sit immediately after the `user.message`, `user.tool_result` or `user.custom_tool_result` it goes with, and a request may contain only one. It does not replace the top-level system prompt: the text is appended as a `role: "system"` turn that applies to the accompanying turn and every later one. Please confirm that the agent's model accepts mid-conversation system messages, because the event is supported only there.

**`max_iterations` is too high.** This field counts evaluation-to-revision cycles before giving up, and its ceiling is 20. The default of 3 applies if you remove it.

**`content` has the wrong shape.** A `user.message` takes an array of blocks (`text`, `image`, `document`, or `redacted`, the placeholder for content withheld by Anthropic model policy).

The rest of the outcome event is fine: `description` states what to produce, `rubric` states how to grade it, and the agent begins work on receipt. Suggested version:

```json
[
  {"type": "user.define_outcome", "description": "A release summary.",
   "rubric": {"type": "text", "content": "Covers every merged change."},
   "max_iterations": 20},
  {"type": "user.message", "content": [{"type": "text", "text": "Keep it to one page."}]},
  {"type": "system.message", "content": [{"type": "text", "text": "Write in British English."}]}
]
```